**Writing OneNote pages from Claude Desktop**

Whose notebook Claude edits determines which write scope the local Microsoft 365 connector needs. For creating, updating, and deleting pages in a notebook that belongs to a team, a SharePoint site, or another user, the scope is `Notes.ReadWrite.All`. The same page changes in the user's own notebooks use `Notes.ReadWrite`. A Claude Desktop version older than 19.9903.0 rejects the whole connector entry when it lists either one.